**Writing a role once and using it two ways in Claude Code**

Suppose you want a test-runner role that sometimes handles delegated work inside one session and sometimes joins a group of Claude Code instances working under a lead. A single definition covers both uses. Claude Code's experimental agent teams feature, disabled by default and enabled with `CLAUDE_CODE_EXPERIMENTAL_AGENT_TEAMS=1`, accepts a subagent type when spawning a teammate, whether that teammate is displayed in-process or in a split pane. The type may come from any of four subagent scopes: project, user, managed, or plugin. The reusable piece is the subagent definition.